**When debugging a credit token runs out of options**

After comparing bodies and headers without finding why a retry was rejected or a credit didn't apply, a developer using fallback credit on Claude Platform (beta header `fallback-credit-2026-07-01`) can turn to support. The message should identify both calls involved, the one that was refused and the one that retried it with the token. They are identified by their request IDs, so send that pair.